**Major and minor protocol deviations compared in Anthropic's clinical-trial-protocol skill**

Anthropic's clinical-trial-protocol skill, a Claude Code skill in the anthropics/healthcare GitHub repository, drafts preliminary clinical trial protocols. In its guidance for Section 10.10, a protocol deviation is any departure from protocol procedures, from the inclusion/exclusion criteria, or from good clinical practice. Each deviation falls into one of two classes, and the class determines how quickly it is reported and to whom.

| | Major deviation | Minor deviation |
|---|---|---|
| Test | Affects participant safety, rights or welfare, or affects data integrity or study results | Does not affect safety, rights or data integrity |
| Examples | Enrollment of an ineligible participant, administration of the wrong dose, failure to obtain informed consent, failure to report a serious adverse event (SAE) | A visit conducted outside its window (if clinically acceptable), a minor documentation error |
| Report to sponsor | Immediately (within 24 hours) | Routine reporting, with data transmission |
| Report to the institutional review board (IRB) | Per IRB requirements, typically within 5-10 days | The guidance names IRB reporting for major deviations |

The two classes have something in common. The sponsor hears about every deviation, whether major or minor, and the study site maintains a deviation log as documentation.

The out-of-window visit carries a condition: it serves as an example of a minor deviation only when the timing is clinically acceptable. The 5-10 day figure is likewise a typical range, and the IRB's own requirements govern the actual deadline. Protocols generated with the skill are preliminary and do not constitute FDA or IRB determination or approval.